To halt the coordinator and its subagents together in a Claude Managed Agents multiagent session (beta), a single event is enough, provided it names no thread. All non-archived threads are then interrupted, the primary among them, so a developer hoping to pause only the coordinator would stop more than intended. Open dynamic workflow runs have their own rules. The event is `user.interrupt` with `session_thread_id` omitted, shown here in the Python SDK:

```python
stop_all = {"type": "user.interrupt"}
client.beta.sessions.events.send(session.id, events=[stop_all])
```